Does self-hosting mean building new machines? An engineer at a video-rendering shop asks because the shop already runs its agent's sandboxes on its own hardware, with workers that take jobs from hosted Claude Managed Agents. The shop is now installing a self-hosted Claude Managed Agents server as well.

New workers aren't required. A self-hosted server has its own database and its own workers, so the existing workers need reconfiguring before they serve it. A team that already runs self-hosted sandboxes with the hosted service can point the same workers at its server.

The server starts empty and has no cloud environments, so the shop creates a `self_hosted` environment on it for the workers to serve. It keeps a worker polling each environment, because a session without one stalls with no error at the first call that needs a worker.